`Unknown command: /<name>`, `error: unknown command '<name>'` and `error: unknown option '<flag>'` are the usual responses when you type a plugin command spelling that Claude Code doesn't have. The first appears inside a session. The other two come from the `claude` binary in your shell. For example, `/install <plugin>` returns `Unknown command: /install`, and `claude plugin add <source>` returns `error: unknown command 'add'`.